Claude's Microsoft 365 connector can be tested with a simple SharePoint lookup before it is announced to an organization. The person setting it up can run the test or ask a member to. First connect a work or school account. Then start a new conversation, select **+**, find **Microsoft 365** under **Connectors** or **Plugins**, and turn it on. Ask Claude to find a document known to be in SharePoint, and compare Claude's answer with SharePoint itself.